**Allow creating new API keys** is the organization-wide control for key creation on Claude Platform. An organization admin turns it off on the Claude Console's Security page (`platform.claude.com/settings/security`) to block new API keys across the whole organization. A second setting on that page has a smaller reach: **Allow creating new API keys in default workspace** controls only keys scoped to the default workspace.